Anthropic's article "More ways to work with Claude: Sheets, Whiteboards, and Interactive Connectors" quotes customers on knowledge-work uses of Claude. Accenture said Claude is helping it transform the way its legal teams work. Datadog said its product managers use Claude to move from an idea to a feature brief, PRD and testable prototype much faster. Another customer said its FP&A team used to spend about 10 hours every forecast cycle on slides, commentary and validation, and brought that to under 30 minutes by automating the assembly work in Claude.